**Could I skip the backend and sign Zoom Cobrowse tokens in the browser for a quick build?**

No. The Cobrowse SDK authorization reference in the partner-built Zoom plugin, part of Anthropic's knowledge-work-plugins GitHub repository, sets three security rules for the JWTs (JSON Web Tokens) that customers and agents use to authenticate. First, generate tokens server-side only. Second, never expose the SDK Secret in client code; the SDK Secret is the value that signs each token, so signing in the browser would put it there. Third, use reasonable expiration times, which are set through the token's `exp` claim. The plugin's own customer and agent examples expire 3600 seconds, or one hour, after they are issued.